**How CMake finds GTKmm, SDL2 and ALSA for a Zoom Video SDK app**

A GTK desktop app built on the Zoom Video SDK for Linux depends on three system libraries: GTKmm (the C++ wrapper for GTK), SDL2 (video rendering) and ALSA (audio). To let CMake find them, the build file goes through pkg-config, asking for the modules `gtkmm-3.0`, `sdl2` and `alsa` once `PkgConfig` itself has been found:

```cmake
find_package(PkgConfig REQUIRED)
pkg_check_modules(GTKMM REQUIRED gtkmm-3.0)
pkg_check_modules(SDL2 REQUIRED sdl2)
pkg_check_modules(ALSA REQUIRED alsa)
```

These four lines open the GTK CMakeLists.txt excerpt in "SDK Wrappers and GUI Integration", a guide in the partner-built Zoom plugin from the knowledge-work-plugins repository.